`read_only` access on a memory store, in a self-hosted Claude Managed Agents sandbox (beta), protects the store from upload but not from local modification. Three things are blocked. The worker's `write` and `edit` tools refuse to write under the store's directory. The worker uploads nothing from that directory. The memory store endpoints reject write requests that use the session's `secret` (`Secret` in C# and Go), the per-session credential on the work item.